Redeploy and restore are the two rollback methods for self-hosted Claude Managed Agents, and the choice matters because an upgrade's database migration can't be reversed. Redeploy runs the old release on the migrated database. It applies when the old release accepts that database, and you keep every record. Restore brings back your database backup. It applies when the old release refuses the migrated database, and you lose everything written since the backup started.